A TLS handshake error, a connection reset, or another connection-level failure on an API request prompts Claude Code to read the mutual TLS (mTLS) client certificate and key again. Turning this reload off has a consequence: files that were rotated get picked up only at the next startup or the next time Claude Code applies settings. In v2.1.232 and later, the environment variable that disables the reload is `CLAUDE_CODE_DISABLE_MTLS_RELOAD_ON_STALE_CONNECTION`, set to `1`.

```json
{
  "env": {
    "CLAUDE_CODE_DISABLE_MTLS_RELOAD_ON_STALE_CONNECTION": "1"
  }
}
```